**My guess is that once etoro's staff had AI agents, review became the slow part, more than producing prototypes. Did it go that way?**

Yes, and it showed up early. Anthropic's case study on etoro reports that CEO Yoni Assia began running his own fleet of Claude agents in January. Non-developers then used the same agents and were shipping working prototypes faster than the engineering team could review them. That moved the bottleneck. The hard part for etoro, a trading and investing platform answerable to regulators in multiple markets, became turning those ideas into reviewed, compliant product at the pace its 2026 plan required.